**Q: I run connectors for our Claude Enterprise org. What has to be true for someone on a custom role to skip the confirmation prompt on a connector tool?**

Two settings must both be "Always allow": the organization-wide tool policy (set per tool under Organization settings > Connectors) and the highest grant for that tool across the member's custom roles. Claude takes the stricter of the two as the member's effective ceiling, which limits their personal approval menu. With an "Always allow" ceiling, the member can choose Always allow, Needs approval, Blocked, and Always ask if that option is available. This applies only to members whose role is set to "Custom." Claude Cowork adds a separate gate for write-capable tools, and Claude Code also applies Managed Settings policies.